# Design note: handling responses from Delete RBAC Group

This note describes how an internal admin tool should interpret replies from the Claude API's Delete RBAC Group endpoint, `DELETE /v1/organizations/rbac_groups/{rbac_group_id}`. The endpoint deletes an RBAC (role-based access control) Group and is available only to Claude Enterprise organizations. The tool does not submit groups provisioned by an identity provider (source type `"scim"`) while a directory is connected, since the API cannot delete those.

## Success path

When the status is HTTP 200, the body is a `DeletedRBACGroup` object. The tool takes the deleted group's ID from `rbac_group_id`. It ignores `id`, which is deprecated. Nothing is lost by skipping `id`, because its value always equals that of `rbac_group_id`.

## Failure path

The tool branches on two values: the HTTP status and the string at `error.details.error_code` in the response body, where this endpoint reports its own error codes. Three combinations get named cases:

1. Status 403 with `sandbox_egress_restricted`.
2. Status 400 with `rbac_group_grants_owner_access`.
3. Status 400 with `rbac_group_owner_access_unconfirmed`.

The first case is the only endpoint-specific code that arrives with 403. The second and third share status 400, so the code string is what separates them.

## Fallback

These three cases are not the full set of possible failures. The general HTTP errors of the Claude API can come back from any method, this one included. The tool therefore keeps a default branch that shows the operator the status and the full response body whenever no named case matches.